**Claude in Excel sometimes stops and asks me to confirm before doing something. I usually just click through. Is that a problem?**

It can be, so slow down on those prompts. When Claude for Excel proposes a risky operation, the add-in asks you to confirm before the operation runs. That pause is your chance to verify the action. Files from external sources, such as downloaded templates, vendor files and data imports, can contain prompt injections, which are hidden instructions that try to trick Claude into unintended actions like extracting data or modifying records. Review every confirmation carefully, and give extra attention to the ones that appear while you are working with an external file.